**Running lookups side by side**

Sofia, a data engineer, wrote a Model Context Protocol (MCP) server so that Claude Code can look up table definitions in her warehouse. A typical task needs several lookups, none of which modifies anything, and she'd like them to run at the same time. She was about to write a batch tool that bundles them.

An annotation does the job. When a tool's `tools/list` entry sets `readOnlyHint` to `true` under `annotations`, it declares that the tool changes nothing, and Claude Code runs the tool's calls in parallel with other read-only calls:

```json
{
  "name": "describe_table",
  "annotations": {
    "readOnlyHint": true
  }
}
```

The same hint marks the tool as safe to call twice, so Claude Code can repeat a pending call to an HTTP server or claude.ai connector once after a connection closes. It belongs only on tools that change nothing.